**`POST /v1/vaults/{vault_id}/credentials` with `type: wag`**

The vault credentials endpoint of self-hosted Claude Managed Agents creates a `wag` credential, which lets an agent use a workload authorization grant (beta) for an MCP server. With single sign-on, `Authorization: Bearer <token>` takes the place of `x-api-key`. Of the steps that give an agent access, this is the sole request needing the `self-hosted-2026-12-01` beta.

```bash
curl -sS --fail-with-body "$ANTHROPIC_BASE_URL/v1/vaults/vlt_011CZkZDLs7fYzm3hXhGLUvx/credentials" \
  -H "x-api-key: $ANTHROPIC_API_KEY" \
  -H "anthropic-version: 2026-10-21" \
  -H "anthropic-beta: managed-agents-2026-04-01,self-hosted-2026-12-01" \
  -H "content-type: application/json" \
  -d '{
    "display_name": "Tickets",
    "auth": {
      "type": "wag",
      "mcp_server_url": "https://mcp.example.com/tickets",
      "scope": "tickets:read"
    }
  }'
```